Among the plugins in the Claude plugin marketplace on claude.com that carry the "Anthropic verified" mark is one called Reco. Someone checking whether a marketplace plugin has that label can find it on Reco's page, located at the address claude.com/marketplace/plugins/reco, where a "View source" link is offered under "Plugin source" as well.